**No extra instructions alongside the tool output**

An application has looked up order `A-1001` for a pending call and wants to add "and summarize it briefly" to the same user message. With programmatic tool calling on the Claude API, where the tool sets `AllowedCallers` and the pending call arrives in Go as a `ToolUseBlock`, that added text block does not belong there. The user message of the answering request is limited to one kind of content, the `tool_result` block. That request separately needs the container id, which the API requires.